**CLI tool: print Claude's reasoning, then its reply**

*Terse version: Claude API, TypeScript SDK, thinking on. What's the loop?*

Walk `response.content`, the array of content blocks, and branch on each block's `type`:

```typescript
for (const block of response.content) {
  if (block.type === "thinking") {
    console.log(block.thinking);
  } else if (block.type === "text") {
    console.log(block.text);
  }
}
```

Reasoning lives in the `thinking` property of thinking blocks, and the answer lives in the `text` property of text blocks. The `type` check narrows the union so that TypeScript lets you read each property.

One catch affects the first branch. On Fable 5/5.1/5.2, Mythos 5/5.1/5.2, Opus 4.7+ and Sonnet 5+, the thinking text is empty unless the request included `thinking: { type: "adaptive", display: "summarized" }`.